Nine tools make up the set that Claude can use for Flourish client data. Four are "get" tools: `flourish_get_me`, `flourish_get_pending_invitations`, `flourish_get_rates` and `flourish_get_user`. Three search for users: `flourish_search_users_by_email`, `flourish_search_users_by_id` and `flourish_search_users_by_name`. The remaining two are `flourish_invite_user` and `flourish_list_users`. All nine belong to the Flourish MCP Server, the server for financial advisors that appears in the Claude marketplace under the Flourish Financial listing.